**Q: I'm new to this. How do I figure out who is actually behind an MCP server before I put it on my laptop?**

Work backward from the package to the people. A local Model Context Protocol server runs as a process with your account's privileges, so you want to know whose code it is. First, see whether the package can be tied to a source repository. Second, see whether that repository belongs to a real maintainer or organization you can name. Third, look at the repository's activity and judge whether it is recent and plausible. Abandoned projects taken over by a new publisher and lookalike repositories are both known ways for a malicious server to spread. Passing these checks tells you who you're trusting, though it can't prove what the server will do.